**Falling back to staging and latest when arguments are left out**

A deploy command in Claude Code may be invoked without an environment or a version. To cover that case, a template in Anthropic's plugin-dev plugin declares `argument-hint: [environment] [version]` and writes each positional argument in shell-style default form, so a missing first argument becomes staging and a missing second one becomes latest:

```markdown
Environment: ${1:-staging}
Version: ${2:-latest}
```

The template also prints a note saying that defaults are used for missing arguments. This slash-command technique is listed as Optional Arguments with Defaults in the command-development skill's advanced-workflows reference.